Each time grading containers were given less network reach, Anthropic's coding benchmark lost problems. The starting subset, picked to work with Anthropic's evaluation harness, held 482. Limiting the containers to internal package mirrors broke four problems and left 478. Removing network access entirely, as in the Claude Fable 5.2 runs, made the reference solution fail on 15 of those and left 463. This explains why Anthropic's SWE-bench Pro results for Claude models cite three different totals.